**A warning in the logs about gateway sign-in**

After a Claude Desktop update, a platform engineer at an insurance broker spots a deprecation warning in the logs. Colleagues still sign in to the company's inference gateway without trouble, so he wonders whether something is about to break.

The warning comes from the managed configuration of his third-party (3P) deployment, the settings that administrators control for users. Claude Desktop v1.12603.1 (2026-06-11) deprecated the `"sso"` value of the `inferenceGatewayAuthScheme` key. Configurations that used it kept working and logged a deprecation warning, which explains why sign-in still succeeded.

The replacement uses a different key. The engineer sets `inferenceCredentialKind` to `"interactive"` and stops relying on `inferenceGatewayAuthScheme` set to `"sso"`. Only the `"sso"` value was named as deprecated in that release, not the whole `inferenceGatewayAuthScheme` key.